Two calls is the ceiling for sending a notification in the StockPilot workshop, and going above it is treated as a sign of over-engineering. One call reads the data, and it can be skipped when the data is already at hand; the other appends the message to the outbox at `/mnt/user/sinks/outbox.jsonl`. The notify-templates skill in anthropics/cwc-workshops describes that read and that append as "the whole job".